# How to show a proposed change with an action button in a Claude Code mod

This how-to draws a diff with a button under it in a pane, the area that a Claude Code mod opens beside the transcript in a wide fullscreen terminal, or above the prompt otherwise. The code is JavaScript and goes in the mod's `ui.render` hook.

1. Get the elements: `const { Box, Button, Code } = $.ui.resolve(e)`.
2. Give `Code` the prop `format: 'diff'`, and set `source` to one or more unified diff hunks.
3. Add a `Button`. It runs the function passed as `onPress`, and in its default form its label appears in brackets.
4. Wrap both in a `Box`. `flexDirection: 'column'` stacks the `children` vertically, and `gap` spaces them apart.

```javascript
const noop = () => {} // replace with your own callback

return Box({
  flexDirection: 'column',
  gap: 1,
  children: [
    Code({
      format: 'diff',
      source: '@@ -1,3 +1,3 @@\n # Mods\n-A mod is a plugin.\n+A mod is a plugin that runs code.\n Read on.',
    }),
    Button({ key: 'save', label: 'Save', onPress: noop }),
  ],
})
```

In the terminal, the `@@` line is not drawn, and line numbers take its place. The removed line is shaded red and the added line green. These two lines are alike, so the words that differ, "that runs code", get a stronger shade.

Users of the VS Code extension see the diff differently. `Code` shows its `source` there as plain text, so the line numbers and the shading are absent.